**Design note: preparing a self-hosted server for unattended agent runs**

This note covers operating choices for scheduled deployments, the feature that starts agent sessions at set times, in self-hosted Claude Managed Agents. It assumes that access has been arranged, which is done by contacting the Anthropic account team.

**Agents shouldn't wait on people.** A scheduled run can halt to wait for a person, and one pending approval can tie up a worker for an hour. We equip scheduled agents only with tools that need no approval. The first message of each run also states that nobody is there to answer questions.

**Start times are approximate.** When every server is busy, a scheduled run yields to people's messages for up to 30 minutes before starting, and several due times within that wait collapse into one run. If this becomes common, the remedies are another server or a higher `scheduler.max_concurrent_turns`.

**Frequency affects retries.** A temporary error such as a rate limit triggers a retry every 2 minutes for as long as an hour. Schedules that run more often than hourly are never retried, so we weigh that before choosing a short interval.

**Missed starts raise an alert.** Server metrics go to Prometheus, where we load the `CMAScheduledRunsMissed` rule from `monitoring/prometheus-alerts.yaml` in the release's archive. The on-call engineer identifies the affected scheduled deployment by finding `deployment_id` in the server's log.

**Restores need a pause step.** Restoring a backup reverses pauses and archives that came after it, which can restart schedules. The restore procedure pauses the restored schedules first and starts a server only afterward.